**Q: Suppose something edits a package inside `node_modules/` between hillclimb rounds. Does the harness approval in the Claude API skill's `runner-scaffold.mjs` catch it?**

No, `node_modules/` falls outside the digest. When the user passes `--approve-harness`, the scaffold records a sha of the runner, any lockfile next to it or in the directory it is run from, and `_state.json.harness_paths`. An edit to one of those files is detected. An edit to an installed package, or to any other file not listed in `harness_paths`, is not.

Think of the sha as a change detector limited to the files it digests. Once the hillclimb loop allowlists the runner command so that rounds can run unattended, the security boundary is that allowlist entry, not the sha.